**Glossary for Managed Agents web tool domain lists**

These terms describe the `web_search` and `web_fetch` entries of the agent toolset in Claude Managed Agents (beta header `managed-agents-2026-04-01`).

**Domain list.** Either `allowed_domains`, the only hosts a tool can reach, or `blocked_domains`, the hosts it cannot reach. Java and PHP spell them `allowedDomains` and `blockedDomains`; C# and Go use `AllowedDomains` and `BlockedDomains`. Neighboring settings follow the same pattern: `maxContentTokens`, `userLocation` and `permissionPolicy` in Java and PHP, `MaxContentTokens`, `UserLocation` and `PermissionPolicy` in C# and Go.

**Plain hostname.** The required shape of an entry: a registrable domain name or one of its subdomains, with no scheme (`https://example.com`), port (`example.com:443`), credentials or whitespace. ASCII letters, digits, hyphens, underscores and dots are permitted.

**Label.** One dot-separated part of a hostname. A label may not begin or end with a hyphen, and a name made of a single label, such as `intranet`, is refused.

**Registry suffix.** An ending like `co.uk` or `gov.uk`. It cannot be listed alone, and neither can a top-level domain such as `com`. List `example.co.uk` instead.

**Punycode.** The `xn--` form in which an internationalized domain name must be entered, since non-ASCII characters are rejected.

**Path suffix.** The `/blog` in `example.com/blog`. Only `web_search` domains may carry one, and it must be free of spaces, `?`, `#`, `$`, `,`, `|`, `^` and `!`. On `web_fetch`, a path such as `example.com/*` is an error.

**Trailing slash.** A single `/` after the domain, which is ignored.